**Any tips for a better first draft from Claude Cowork? I want decision log entries that look like ours, and I want reviewing them to go faster.**

Two habits cover both goals. First, drop an example you like into the working folder, such as a past entry written the way your team prefers, and Claude matches its structure and voice. Second, add this line to your prompt:

```
flag anything you're not confident about
```

The flags show you where to look first when you review the draft, so you can begin with the points Claude marked as uncertain before reading the rest.